**I assumed adding "don't use cream" to my prompt would get varied designs out of Claude Opus 4.8. Now everything is just a different single color scheme. Why?**

Claude Opus 4.8's default design style (cream backgrounds, serif display type, terracotta or amber accent) is persistent. Generic instructions like "don't use cream" or "make it clean and minimal" tend to move the model onto another fixed palette instead of producing variety, which matches what you observed.

Two approaches work reliably. The first is to specify a concrete alternative, since Claude Opus 4.8 follows explicit specs precisely. The second is to have the model propose options before building, which breaks the default, gives the user control, and yields meaningfully different directions across runs.